**Q: We reconcile spend by summing each subagent thread's `list_cost` in Claude Managed Agents. Is that sum safe to report as the session's cost?**

A: It isn't. Every thread has its own `usage` with a per-thread `list_cost` and `active_seconds`, but those costs do not add up to the session total. Two things cause the gap. The session figure additionally includes session running time, and each figure is rounded independently, so rounding differences accumulate across threads.

The session-level figure is the authoritative one. Get it from the `session.usage` event, which appears on the session stream and in the events list, or from the `usage` field of the session object. Thread-level numbers remain useful for seeing which thread consumed the most.